# The device name menu and Detach simulator

The device's name at the top of Claude Code Desktop's iOS Simulator pane (public beta, macOS) is clickable. It opens a list of simulators, each with its OS version and whether it's booted, and selecting one switches the device that the pane shows. The same place offers **Detach simulator**, which stops streaming the device without shutting it down and returns the pane to its **Attach simulator** state. A simulator that Claude Code Desktop booted shuts down 10 minutes after you detach it from its pane.